**Limiting Claude Desktop sign-in to your claude.ai organization**

To control which claude.ai organizations may sign in to Claude Desktop, begin by copying your organization ID from claude.ai admin settings. An organization that already uses the matching setting in Claude Code reuses the identical ID. Confirm that devices run v1.2581.0 or a later version of Claude Desktop, then put the ID in the Claude Desktop policy, the device policy that IT deploys for the app. The key is `forceLoginOrgUUID`, and a minimal Linux policy at `/etc/claude-desktop/managed-settings.json` reads:

```json
{"forceLoginOrgUUID": "xxxxxxxx-xxxx-xxxx-xxxx-xxxxxxxxxxxx"}
```